**Grouping by `tags.claude_apps[cost_code]`**

`tags.claude_apps[cost_code]` is a grouping dimension in the Usage and Cost Analytics API. It returns cost for each value of the `cost_code` tag across claude.ai projects, chats and sessions. The part in brackets is a tag key, so put your own key there; `claude_apps` stays exactly as written. In the Python SDK it is passed as an argument to `client.beta.organization.analytics.cost.list`:

```python
group_by=["tags.claude_apps[cost_code]"]
```

Reports that include chat and session tags this way are in beta for eligible Claude Enterprise organizations.